**The `expires_at` on my container is nowhere near a month away. Is the container gone for good once it sits idle?**

A short idle period doesn't end it. The code execution containers used by programmatic tool calling on the Claude API, where Claude's code calls your tools, expire 30 days after creation. After about 5 minutes of inactivity, a container is checkpointed. Sending a request with its ID inside the 30-day window restores it.

The `expires_at` timestamp in the response's `container` field is a shorter rolling value, and it doesn't report the 30-day limit. To judge whether a stored container ID can still be restored, count 30 days from when the container was created instead of reading that timestamp.